**What you can reuse after leaving the cloud environment**

Much of a Claude Managed Agents (beta) setup stays valid when tools move onto your own hosts. Your application keeps authenticating with the same API key, AWS credentials, or Google Cloud credentials. Skills and MCP servers remain, as does the agent definition. Memory stores are retained too, unless you use Claude Models on Google Cloud (Anthropic managed) or Claude Platform on AWS, where they are left behind. All of this describes the move from a cloud environment to a self-hosted sandbox.